# Worked Example: Skipping the Deprecated State in an MCP SDK

A twelve-month deprecation window only helps people who actually see it. This example shows how a consumer of a Model Context Protocol (MCP) SDK could miss it under SEP-2596, the Final Process SEP on feature lifecycle created 2026-04-17.

Take four hypothetical specification revisions and one feature:

1. Revision A lists the feature as Active.
2. Revision B marks it Deprecated. The twelve-month minimum starts when B is released.
3. Revision C still lists it as Deprecated.
4. Revision D, released after the floor has passed, removes it.

A team builds on a Tier 1 SDK (the tier defined by SEP-1730, MCP's SDK tiering system) while A is current, then leaves the dependency alone and next updates after D ships. If that SDK supports nothing but the latest revision, the team jumps from a revision older than the deprecation to one newer than the removal. The Deprecated marker that Tier 1 SDKs are obliged to carry never reaches them.

SEP-2596 draws the conclusion that the length of revision support in Tier 1 SDKs determines whether the deprecation window is observable at all. Its suggested remedy is a trailing window: Tier 1 SDKs would support every revision released as Current within a period no shorter than the twelve-month floor.

That remedy was proposed as an open question and not adopted. Revision support is a different matter from the lifetime of a single feature, and SEP-2596 sets no duration for it. The policy was directed to an amendment of SEP-1730, meant to move forward in parallel with SEP-2596.